**Briefing for Workspace Owners: AI CRM by MakeBox**

**What it is.** The Claude marketplace lists AI CRM by MakeBox as a plugin for working with an authorized customer relationship management (CRM) location. The work goes through MakeBox MCP, where MCP is short for Model Context Protocol.

**What it connects to.** The plugin's connector is called Makebox Crm, and the address it connects to is mcp.makebox.ai.

**Adding people.** The component that speaks directly to owners is `ai-crm-team`. It explains how an owner does three things in the MakeBox MCP workspace:

1. Adds a colleague.
2. Allocates a paid seat.
3. Assigns module permissions.

The listing describes this component as explaining these actions, and it names the owner as the person who performs them.

**Looking over schedules and sales.** For a view of bookings and deals, the plugin includes `makebox-crm-calendar-sales`. Within an authorized location, it reviews MakeBox CRM calendars and appointments, along with sales opportunities and pipelines. An owner who asks Claude to go over the appointments or a pipeline in that location is asking for the kind of review this component is described as doing.

**AI agents and knowledge bases.** An owner who wants to know about these features can turn to `makebox-crm-ai-agents`. According to the listing, its job is to "Explain the availability of AI agents and knowledge-base operations in the AI CRM by MakeBox Claude directory profile." The description concerns availability in that directory profile specifically.